**What did Claude Code 2.1.144 do about stalled streams and slow MCP startup in headless runs?**

It made one change for each. For the rare case where a stream stalls before any response arrives, Claude Code 2.1.144 retries streaming once; previously it fell back to a slower non-streaming request. For SDK and headless use, the pre-wait for MCP servers now overlaps with startup instead of blocking before the first turn. The changelog puts the gain from that second change at up to 2s faster when MCP servers are slow to start.